Firewall logs at a university IT office show staff computers trying to reach hostnames that begin with `browser-intake-`. Administrator Lars traces them to Claude Desktop on third-party (3P) and wants to know whether to let them through.

These hosts belong to essential telemetry, which covers crash and error reporting and performance timing. While `disableEssentialTelemetry` is `false`, Lars allows `claude.ai`, which receives both crash and error reports and performance timing, and these hosts for performance timing:

- `browser-intake-datadoghq.com`
- `browser-intake-us3-datadoghq.com`
- `browser-intake-us5-datadoghq.com`
- `browser-intake-ap1-datadoghq.com`
- `browser-intake-ap2-datadoghq.com`
- `browser-intake-datadoghq.eu`
- `browser-intake-ddog-gov.com`

Crash and error reports go to `claude.ai` from Claude Desktop 18.19841.0 onward. Earlier versions send them to Sentry at `sentry.io`, `*.sentry.io`, and `*.ingest.us.sentry.io`, so Lars keeps those allowed until every device has updated.